The `Cost:` label in Claude Code's screen reader mode marks the session cost summary, which is printed when Claude Code exits, if the account shows costs. Screen reader mode is the opt-in interface of plain, labeled lines for tools such as VoiceOver and NVDA. That exit summary is where costs are announced. Claude Code gives no cost announcement per turn, which is a known limitation of the mode.